A public librarian is compiling a handout of Claude add-ons for three groups of patrons: teenagers preparing for exams, small business owners who train staff, and a club that hosts a monthly game night. He wants to know whether one quiz-making entry belongs under all three headings.

The entry is the Kahoot! plugin, and the category tags on its Claude marketplace listing show how it is classified. There are ten: Quiz Maker, Interactive Quiz, Formative Assessment, Employee Training, Engagement, Education, Study Tools, Trivia, Team Meeting, and Test Prep. For the teenagers, Test Prep and Study Tools apply. Employee Training and Team Meeting line up with the business owners, while Trivia suits the game night club. Going by these tags, the librarian has grounds to place the Kahoot! plugin in each part of his handout.